An operations director at a logistics firm is deciding which teams should hear about a new way to reach contracts from their AI assistant. The lawyers, the account executives and his own operations staff all open the firm's contract tool every day, and he wants to know whether the add-on is meant for lawyers alone.

The add-on is the SpotDraft plugin for Claude, and its Claude marketplace listing names a wider audience. In the listing's words, it is "Built for legal, sales, and ops teams who live in SpotDraft daily and want contract context without leaving their workflow." All three of his groups appear in that sentence. The description also carries two conditions: the teams use SpotDraft daily, and they want information about contracts available without stepping out of the work they are doing. His lawyers, sellers and operations staff match the audience that the listing states.